Error handling that branches only on error codes will miss one class of failure in the Claude Tag API, the beta API for Claude Enterprise organizations only. Nine entries in `path_prefixes`, a 300-character `display_name`, or a `jwt_lifetime_seconds` of 0 each produce a `400` that carries no code. These are violations of the field limits for Claude Tag Bundle credentials, which also apply to `allowed_hosts`, `headers`, header `name` and `value`, `username`, `password`, `key`, `private_key`, `token_endpoint`, `issuer`, `audience`, `subject` and `scope`.